**How to set up the `ai-governance-legal` plugin**

These steps cover the first run of the AI Governance Plugin (`ai-governance-legal`) from Anthropic's claude-for-legal GitHub repository.

**1. Gather the seed documents.** Seed documents are the team's own materials that the plugin reads to learn how the team works. Collect the following if they exist:

- the AI policy or acceptable use policy
- one prior impact assessment
- key vendor AI agreements
- a model inventory or approved tool list

**2. Start the cold-start interview.**

```
/ai-governance-legal:cold-start-interview
```

**3. Answer the questions.** The interview asks whether the organization builds AI, deploys it, or does both. It also establishes which regulations actually apply, where the use case red lines fall, and what a good impact assessment looks like for this team. The plugin then reads the seed documents to learn the team's real positions and house style.

**4. Note where the profile is saved.** The cold-start-interview skill combines the interview and the seed documents into a practice profile and writes it to this path:

```
~/.claude/plugins/config/claude-for-legal/ai-governance-legal/CLAUDE.md
```

Updating the plugin does not erase this configuration.

**5. In a multi-client private practice, use matter workspaces.** The `/ai-governance-legal:matter-workspace` command is meant only for private practices that serve multiple clients. Its options are new, list, switch, close and none. Each client or matter is isolated in its own workspace so that context does not leak from one to another.